Sofia looks after internal tooling at a law publisher. Over the past year her team rolled out several add-ons in its Anthropic organization, and she has been surveying colleagues to learn which ones see any use. Few people answer the survey, so she wants a Rust script that fetches the activity records instead.

The analytics resource of the Anthropic Rust SDK, `client.organization().analytics()`, lists connector, plugin and skill activity with three separate calls. Awaiting each one returns the type shown.

| Call | Endpoint | Returns |
| --- | --- | --- |
| `connectors().list(ConnectorListParams)` | `GET /v1/organizations/analytics/connectors` | `Page<AnalyticsConnectorActivity>` |
| `plugins().list(PluginListParams)` | `GET /v1/organizations/analytics/plugins` | `Page<AnalyticsPluginActivity>` |
| `skills().list(SkillListParams)` | `GET /v1/organizations/analytics/skills` | `Page<AnalyticsSkillActivity>` |

Sofia's script makes all three calls and handles three record types.

```rust
// params: PluginListParams -> Page<AnalyticsPluginActivity>
client.organization().analytics().plugins().list(params).await
```